Fetching every matching Workspace is what the Anthropic Terraform provider's `anthropic_workspaces` data source does when no cap is given: leaving the Number argument `max_items` unset, or setting it to 0, fetches all items, while another value sets the maximum. Two Booleans decide which kinds of Workspace are in the response. Whether archived Workspaces are returned depends on `include_archived`, and whether the organization's default Workspace is returned depends on `include_default`.

```hcl
data "anthropic_workspaces" "example" {
  include_archived = false
  max_items        = 20
}
```